**Pricing a request whose upstream ID names no model**

A Microsoft Foundry deployment name or an Amazon Bedrock application-inference-profile ARN carries no model name. From v2.1.218, a Claude apps gateway prices such a request at the list price of the `models[].id` mapped to it. Two checks come first: a `pricing.overrides` row matching the serving upstream (v2.1.227 or later), then list price for an upstream ID that the Claude Code cost table recognizes in Anthropic, Amazon Bedrock, Google Cloud's Agent Platform, or Microsoft Foundry form. The unknown-model tier comes last. This sequence is the usage meter's rate order.